**Q: Why not start round one right away? The eval for our Claude-powered agent executes cleanly, and I figure any measurement beats none.**

A broken measurement is worse than none when you hill-climb on it. Hill-climbing means changing the app round after round to move an eval score, so a misleading harness leads you to "improve" an artifact, declare victory and ship nothing. An eval that runs is not yet an eval you can trust. Before spending a round of `/claude-api hillclimb`, rule out that the harness is misleading you. For example, confirm that a tool the score depends on really appears in the agent's tool list, recompute the headline number from the raw per-case results, and read the grading on a handful of the lowest-scoring baseline cases.